A data scientist on a Pro plan wants to know which habits to change first so her Claude Code usage lasts longer. The Recommendations part of `/usage`, shown on Pro, Max, Ultra, Team, and Enterprise plans, suggests changes one row at a time. Every row opens with a share of her recent usage, never below 10%:

```text
25%  Trim ~/code/api/CLAUDE.md · 49k tokens per request
```

She first reads this as a promise of a 25% saving, which is wrong. The percentage says how much of her usage the suggestion applies to, and it is not a measure of what the change would save. When she adds up the rows and gets a total above 100%, nothing is broken: a single request can count toward more than one row.